An organization that does not have Bundle Credentials enabled can receive a 403 from the beta Claude Tag API on that account. Deleting the credential is still possible in claude.ai, where an owner of the organization can do it. The response identifies this situation with the error code `claude_tag_credentials_not_enabled`, and its details use the type `BetaClaudeTagCredentialsNotEnabledErrorDetails`.